**One run, one number, no error bar**

Running a Claude API eval a single time gives a pass rate with nothing to show how far it would move on a second run. Without that spread, a small lead for one configuration cannot be judged, and any lead narrower than the run-to-run spread carries no meaning. Reported results therefore need intervals, and intervals need repeated trials of the cases. Those repeated trials, which the runner must support, are called reps.